**Listing one person's prompts in order (Claude Enterprise)**

To see what a particular employee asked Claude in Excel, PowerPoint, Word, or Outlook during a session, a Claude Enterprise administrator queries the organization's custom OpenTelemetry collector. Either `user.email` or `user.account_uuid` selects the person, and `session.id` narrows the data to a single session. Sorting by timestamp restores the order of turns. Each turn's prompt is then in `user.message` and its file is in `document.url`. In Claude for M365 telemetry, the spans to filter and read this way are the `agent.query` spans.